# Claude Tag and protected health information

Claude Tag is Claude working in a team's Slack channels with its own accounts in the team's tools. It is not a HIPAA-eligible service under Anthropic's Business Associate Agreement (BAA), and protected health information (PHI) must not be submitted to it. Where anyone in the Slack workspace handles PHI, Claude Tag should be configured so that it cannot read, search or connect to places that might include PHI.

The emphasis falls on access because of how retention works. Channel memory and session transcripts are both kept. An admin who deletes a memory file has not deleted any transcripts, and there is no control for deleting one thread's transcript. What Claude can reach is therefore the boundary that admins design.

One organization-level setting rules the product out. If a Claude organization has Anthropic's HIPAA configuration applied to Claude Code and Cowork in local mode, Claude Tag isn't available in that organization. The route forward is to ask the account team about a separate Claude organization, without that configuration, to hold the Slack pairing, which is the link between the Slack workspace and a Claude organization.

Should PHI reach a channel anyway, two sets of duties apply together. Anthropic publishes steps for PHI posted where Claude can read it, and the organization follows those alongside its own incident-response, HIPAA, retention and legal-hold obligations. When those steps involve emailing Anthropic, the email must leave the PHI itself out.